**Sorting candidate header names for a verdict request**

Take five names a developer might add so an AI security server can authenticate Claude's verdict requests. `Host` is out as a request-framing header, like `Content-*`. A name matching `X-Forwarded-*` is out as a client-address header. Names matching `webhook-*` are held for signatures, and `X-Anthropic-*` is a reserved prefix. A name containing `_` needs `-` instead, and only standard HTTP token characters fit. Proxy and cookie headers are reserved too, and values are restricted to printable ASCII. These rules govern **Custom request headers** in Claude Enterprise Inference hooks.